The `/asana-setup` command in the Asana plugin for Claude Code (anthropics/claude-plugins-official) includes an explicit restriction on Claude: "Do NOT run `claude mcp add` yourself". Claude's role is to print the steps for connecting to Asana's V2 MCP server. The stated reason is that the `--client-secret` flag opens a hidden TTY prompt, meaning a terminal prompt that does not display what is typed, and this needs a real terminal. The user therefore runs the command in their own terminal.